**Asking Cowork to schedule a task in Claude Desktop**

To fill in a request to schedule a Cowork task, a person can use the Schedule button or type `/schedule`, which works like the button. Looking for the command in the slash menu won't help, because Claude Desktop v3.6556.1 took `/schedule` out of that menu on 2026-10-22 and gave the typed text this behavior.